**"Client-side checks" and "server-side checks"**

"Client-side checks" is the term that announcements use for the built-in safety check in Claude Code, which reviews Auto mode actions when the model provider doesn't and which ends on February 16, 2027. "Server-side checks" refers to the review performed by the model provider. Administrators of Claude Desktop on 3P meet both terms in announcements about the end of the built-in check, since Claude Code runs Claude Desktop's sessions.